An empty result for a member's saved instructions has two possible meanings: the member has none, or the instructions are being withheld. The second case applies to some members who took part in a domain claim or began moving data from a personal account into an organization. Saving fresh instructions afterward does not make them show up. This has been the behavior of the beta user preferences endpoint in the Compliance API since January 5, 2027.